**Which tools does Claude call to build or remove MCPJam test suites and individual test cases?**

MCPJam refers to these as evaluation suites and cases, abbreviated to "eval" in tool names. The MCPJam connector for Claude, which links Claude to MCPJam projects for testing MCP servers, includes these five tools for them:

```
create_eval_suite
delete_eval_suite
create_eval_case
create_eval_cases
delete_eval_case
```

Two of them act on suites: `create_eval_suite` and `delete_eval_suite`. The remaining three act on cases, where creation comes in a singular form, `create_eval_case`, and a plural form, `create_eval_cases`, alongside `delete_eval_case` for removal. Together they back the connector's ability to create and manage evaluation suites from Claude.